Midway through a review, a developer at an animation studio wants a suspicious render-queue Claude plugin out of artists' hands, while keeping the chance to restore it if the review comes back clean.

The Plugins API has two options for taking a plugin away from members: one is reversible and one is permanent. The reversible option is for organization-owned plugins, so ownership is the first thing to check. Fetch the plugin with `GET /v1/organizations/plugins/{plugin_id}` and read `owner`:

- `{"type": "organization"}` marks an organization-owned plugin, where the reversible option applies.
- `{"type": "user", "user_id": "user_..."}` marks a plugin in a member's personal marketplace, so the plan should not count on the reversible option.

The API requires an Enterprise Admin API key and is available to Claude Enterprise organizations only, not to Claude Console organizations or those with HIPAA readiness enabled.